"Building Effective Human Agent Teams (Beta)" is built around an example: it follows a team as that team moves from single-player AI to multiplayer AI. Single-player means using AI as an assistant for tasks, and multiplayer looks like building a human-agent team. This short Claude Academy course gives learners a front row seat to the shift so that they can lead the way on multiplayer AI in their own organization.